**Q: Does prompt caching matter for Claude agents that call tools?**

It does. Anthropic names agentic search and tool use among the use cases for prompt caching, the Claude Platform feature that caches frequently used context between API calls. The reason lies in how these workloads run. They involve multiple rounds of tool calls and iterative changes, and each step typically requires a new API call. That matches the situation in which Anthropic says caching is effective: a large amount of context is sent once and then referred to repeatedly in later requests. Anthropic says prompt caching enhances performance in these multi-step scenarios.